The pattern-based fallback in Step 4 of Anthropic's clinical-trial-protocol skill (anthropics/life-sciences repository) applies when the sample size calculation fails. Claude takes the enrollment target from similar trials found in Phase 1, the skill's earlier research stage, and shows this warning:

```
Warning: Sample size calculation could not be performed.
Error: [error message]

Falling back to pattern-based approach using similar trials from Phase 1.
⚠️  IMPORTANT: Sample size requires biostatistician review and validation.

Proceeding with protocol generation using enrollment target from similar trials.
```